Picking between two Haiku versions is the last open item for a laundromat chain's machine-monitoring agent. It should read a washer's error code, think about what it means, and only then decide which log to open.

Claude Platform calls this interleaved thinking, and the two versions differ. Claude Haiku 5.5 has it as an available feature, on by default in the Messages API through adaptive thinking. Claude Haiku 4.5 has it only in beta, and only with the deprecated extended thinking plus the `interleaved-thinking-2025-05-14` header.

The split is the same for the Messages API on the Claude API, Amazon Bedrock, Amazon Bedrock (bedrock-runtime), Claude Platform on AWS and Claude Models on Google Cloud (Anthropic managed). On any of those five, Claude Haiku 5.5 gives the laundromat agent this behavior without a beta or a deprecated thinking mode.